**Q: A friend told me the OnePay integration for Claude has credit score tools, and more than just one for the current number. Is she right?**

She is. The OnePay listing in the Claude marketplace includes three tools named for the credit score:

```
get_credit_score
get_credit_score_factors
get_credit_score_history
```

As the names show, one is for the score itself, one for its factors and one for its history. They are separate from the integration's two credit card tools, `get_credit_card_summary` and `get_credit_card_transactions`, whose names also begin with `get_credit_`.